**`--output-format stream-json` in Claude Code's non-interactive mode**

`--output-format stream-json` makes `claude -p`, the non-interactive (print) mode of the Claude Code CLI, return newline-delimited JSON in which every line is a JSON object describing one event. Combined with two more flags, `--verbose` and `--include-partial-messages`, it delivers tokens while they are being generated:

```bash
claude -p "Explain recursion" --output-format stream-json --verbose --include-partial-messages
```

Token-by-token streaming uses all three flags together on the same command.